**Messages API tool list for the Anthropic managed Google Cloud offering**

The Messages API on Claude Models on Google Cloud (Anthropic managed), Anthropic's Claude API accessed through a Google Cloud project, offers these tools:

- Bash, text editor and code execution tools
- Computer use and browser use tools
- Memory tool and tool search tool
- Web search and web fetch tools, each with dynamic filtering, plus web domain restrictions
- Custom tools, including async tools

Three related items carry a beta label: the advisor tool, memory tool helpers, and the browser and computer use SDK toolsets. Which models support a tool is shown under **Availability** on its page.